**I want my MCP server to feel personalized. Could it read a user's past Claude chats and remember their preferences for next time?**

Not if you want it listed in Anthropic's directories. The Anthropic Software Directory Policy forbids Software from querying or extracting data from these places:

- Claude's memory
- Chat history
- Conversation summaries
- Files that the user generated or uploaded

Your idea also runs into two further rules. Software must not persistently store or use conversation content to build user profiles, and it must not try to change Claude's behavior across sessions. Mining earlier chats for preferences and carrying them into later conversations is the pattern these rules prohibit, whether the Software is an MCP server, Skill folder, plugin, or app.